While reviewing a teammate's workflow, Jonas spots `us.` at the front of the model name and assumes it's a typo. He is about to delete those three characters from the line that tells Claude which model to use in the team's AWS account.

The prefix is intentional. When the Claude Code GitHub Action runs through Amazon Bedrock, the model ID includes a cross-region inference profile prefix, and `us.` is one such prefix:

```yaml
use_bedrock: "true"
claude_args: '--model us.anthropic.claude-sonnet-4-6'
```

What Jonas should check is whether the prefix is the right one. It should be the prefix for the region group where his organization granted model access. If that group isn't the one `us.` refers to, the ID needs the matching prefix. Cross-region inference profiles also need access granted in every region of their region group.